The office computers at a landscaping firm all run Windows, and the developer writing a quote-drafting tool there wants to call Claude from a command line. The install instructions she has seen use a shell script, and she is unsure where to run it.

On Windows, `ant`, Anthropic's CLI for the Claude API, can be installed inside Windows Subsystem for Linux (WSL). She opens a WSL terminal and runs the curl command:

```bash
curl -fsSL https://platform.claude.com/install/ant.sh | sh
```

There is one condition to plan around. Signing in with `ant auth login` stores credentials locally, and if she signs in with the CLI inside WSL, her code should run inside WSL as well so that it finds that sign-in. For the quote-drafting tool, this means launching the program from the WSL terminal where she signed in.